**The limit of `ConnectTimeout` for phone approvals in Claude Desktop**

`ConnectTimeout`, the `~/.ssh/config` setting you raise when a Claude Desktop SSH connection times out, can't extend one particular wait. If the remote machine itself pauses at login for an approval on your phone, you have at most 75 seconds to approve, however high the value is. The case differs when a jump host, an intermediate machine on the way, is the one waiting for you: that time should be added to `ConnectTimeout`.